**`tag_count` on `platform_workspace_created`**

`tag_count` is an optional field, a number or null, on the `platform_workspace_created` activity that the Claude Compliance API returns from `GET /v1/compliance/activities`. It reports how many tags the workspace had when it was created. The count is all that the activity holds about tags, because tag keys and tag values are never recorded. A workspace created with three tags therefore shows a `tag_count` of 3 and nothing about what those tags say.